**Q: My Claude Code notification hook works in a plain terminal, but inside GNU screen the desktop alert shows up only some of the time. Is the hook flaky?**

Check which screen window was showing when the hook fired. A Claude Code hook raises a desktop notification by returning an OSC terminal escape sequence in the `terminalSequence` field of its JSON output, and Claude Code writes that sequence for it. Inside GNU screen, sequences from a background window don't reach your terminal application, so an alert is lost if you have switched to another screen window. Keep Claude Code's window showing in screen.

Also confirm the general limits of `terminalSequence`: it works only in an interactive session while the interface is open, and only from a hook with `async` and `asyncRewake` left off.